**Does Claude Sonnet 5 accept system messages in the middle of a conversation?**

*I read that appending a system-role message updates instructions while keeping the prompt cache. We run Claude Sonnet 5. Can we do that?*

No. Mid-conversation system messages, meaning `{"role": "system"}` entries appended to `messages`, are not available on Claude Sonnet 5. With that model, or any other that lacks support, you have two choices on the Claude API. One is to migrate to a model that supports them. The other is to edit the system prompt or tools directly and accept the invalidation.

The cache follows the order `tools` → `system` → `messages`, and an edit invalidates its own level plus later ones. A system prompt edit costs you the system and messages caches, while a tool definition edit invalidates everything.